`span.model_request_start` and `span.model_request_end` enclose each model request in a Claude Managed Agents (beta) turn that completes normally. On a connection with `agent.message` previews enabled through event deltas, the order is:

```text
span.model_request_start
event_start
event_delta        (once per text fragment)
agent.message      (buffered)
span.model_request_end
```

That sequence is produced for every model request. `session.status_running` stands outside it and is emitted a single time, when the turn opens.